# Local and cloud sessions in Claude Cowork: storage, monitoring, and coverage

On Team and Enterprise plans, a Claude Cowork session runs in one of two places. A local session runs on the user's computer, with code in an isolated virtual machine (VM). A session in the cloud runs on Anthropic's infrastructure. Several administrative consequences follow from the location.

**Storage.** Sessions in the cloud are saved to the member's Claude account, along with their files. Local sessions keep conversation history on the user's computer instead. That local history isn't subject to Anthropic's standard data retention policies, and admins have no way to manage or delete it centrally. Claude Enterprise admins can retrieve it through the Compliance API, although deletion endpoints for local sessions aren't available yet.

**Endpoint monitoring.** An endpoint detection and response (EDR) sensor is an option for local sessions only. Admins can run their organization's sensor inside the VM on the user's computer, and activity in the VM then reports to the console that the security team already uses. The feature is in beta on macOS and Windows. Sessions in the cloud aren't covered by it.

**HIPAA coverage.** On a HIPAA-ready Enterprise plan, the organization's Business Associate Agreement (BAA) covers Cowork sessions in Claude Desktop once the Primary Owner has applied the HIPAA configuration to Claude Code (local mode) and Cowork (local mode). Applying the configuration makes Cowork in the cloud unavailable. An organization that hasn't applied it still has Cowork available, but without BAA coverage.